The Claude Tag Attach Bundle endpoint (beta, Claude API) has a precondition: the Slack channel or Slack workspace named as the target must already be set up. The endpoint attaches a Bundle and does no setup of its own, so attaching never sets a channel up. Setup has to be complete before `POST /v1/organizations/claude_tag/bundles/{bundle_id}/targets` is called for that target.